**PHP client switched from my saved profile to federation after the upgrade. Why?**

*I call `new Client()` with no arguments. The box has both an active profile and the workload identity federation variables.*

The lookup order changed. With no credential passed, the Anthropic PHP SDK release for Claude API version `2026-10-21` takes the first of these that is set:

1. `ANTHROPIC_API_KEY`
2. `ANTHROPIC_AUTH_TOKEN`
3. The profile named by `ANTHROPIC_PROFILE`
4. The workload identity federation variables
5. The active profile on disk

Earlier versions tried the active profile before the federation variables, so yours used to win. Naming the profile in `ANTHROPIC_PROFILE` puts it ahead of federation again.

Step 5 also changed. The active profile is the one that the `active_config` file names, or `default` otherwise. Older releases used no profile when that file was absent.